**Authenticating a review lookup on Google Cloud (Anthropic managed)**

A request for a flagged message sent to `claude.googleapis.com` carries a Google credential in the curl sample, not `$ANTHROPIC_API_KEY` or AWS SigV4 signing. The token is produced as the command runs and sent as a bearer value:

```bash
curl https://claude.googleapis.com/v1/projects/$ANTHROPIC_GOOGLE_CLOUD_PROJECT/locations/global/claudeOrganization/invoke/v1/compliance/review/items/$ITEM_ID \
    -H 'anthropic-version: 2026-10-21' \
    -H "Authorization: Bearer $(gcloud auth application-default print-access-token)"
```

For the beta Compliance API's Get Review Item call on this platform, that application-default access token comes from `gcloud auth application-default print-access-token`.